A product manager at an education company ran her quiz-marking tests once on each of two configurations, and one finished 2 points ahead. She asks whether that is enough to switch.

By the audit checklist of Anthropic's eval-audit-and-sweep skill, from the "Picking the Right Model" workshop, a single run gives a point estimate with no error bar. The harness should support running the same task set several times (three or more is common) and reporting the spread, because differences smaller than the run-to-run spread are not meaningful.

As a rough heuristic, the checklist says a pass-rate difference needs to be several multiples of the run-to-run standard deviation before it is worth acting on. It gives an example close to hers: if the user cares about 2-point differences and the eval's noise floor is 5 points, Claude should say so before any sweep across models or settings.